"Property does not exist" is what the compiler tells a developer at a real-estate listings site. He is writing a TypeScript screen that shows the company's Anthropic credentials, and he typed `client.beta.organization.api_keys`, copied from a colleague's Python notebook.

The resource is there, under a different spelling. In the TypeScript SDK, the Admin API (Claude Platform's interface for managing an organization) names its sub-resources under `client.beta.organization` in camelCase:

| Python | TypeScript |
| --- | --- |
| `api_keys` | `apiKeys` |
| `rate_limits` | `rateLimits` |
| `service_accounts` | `serviceAccounts` |
| `external_keys` | `externalKeys` |

His screen therefore uses `client.beta.organization.apiKeys`. If he later adds machine identities through `serviceAccounts`, the credential matters as well: service account endpoints reject API keys and require an `org:admin` OAuth token, read from `ANTHROPIC_AUTH_TOKEN`. These accessors ship in SDK releases from August 26, 2026 on.